**One field may differ, nothing else**

Rewording the prompt, editing a tool description or moving to another model between runs spoils a comparison of Claude API effort settings, since any shift in cost or pass rate could come from the extra edit. An honest sweep holds the model constant throughout and sends requests whose bytes are the same at every setting. The single field permitted to vary is `output_config.effort`.